**Decision guide: choosing an option in the Claude Security plugin**

After a user installs the Claude Security plugin for Claude Code (in beta) and runs `/claude-security`, the next step is to choose among three options: Scan Codebase, Scan Changes and Suggest Patches. The questions below match each one to a situation.

**Is the whole repository the thing to examine?** Choose Scan Codebase. Each of its findings arrives with a severity, a CWE (Common Weakness Enumeration) category, the potential impact, reproduction steps, and a suggested path to remediation.

**Is the concern a particular set of edits?** Choose Scan Changes. It accepts three kinds of target: a pull request, one commit, or the changes on a branch. The analysis is the same one that Scan Codebase performs, and the research agents go on reading the full repository for context instead of looking at the diff alone.

**Are there confirmed findings that need fixing?** Choose Suggest Patches. This option turns confirmed findings into patches, each of which is reviewed by an adversarial panel. The result is a `.patch` file. Claude can apply the file and use it to open a pull request.